Fast mode launched for Claude Fable 5.2 and Claude Mythos 5.2 on November 9, 2026. It offered output up to 2.5x faster and was billed at premium pricing. Developers could use it in Messages API requests on four platforms: the Claude API, Claude Models on Google Cloud (Anthropic managed), Claude Models on Google Cloud (Google managed), and Microsoft Foundry. On Microsoft Foundry it came as a separate deployment.